"Every Monday, sales by location versus last year, AR aging, and labor percent" sounds like one request, but it bundles several decisions. Building it means settling how often it runs (one-off, weekly, monthly, quarterly), what window each run covers, what the numbers are compared with (prior period, last year, target), how rows are grouped (location, product, customer, channel, rep), and which metrics appear, each with its formula and source. Those five fields, namely cadence, period, comparison, grouping and metrics, form the spec laid out in `reference/report_spec.md` and used by the report-builder skill in Anthropic's Small Business plugin.